# Questions about requesting local sessions from the Claude Compliance API

**Which endpoint lists local sessions, and how far does it reach?**
Send `GET /v1/compliance/apps/sessions/local`. The results span the organizations that the calling key is permitted to read.

**Which headers does it take?**
`anthropic-version` is required. `x-api-key` is an optional header.

**Can I restrict the list to sessions that started in a given period?**
Yes. The `created_at` query object compares against the time of a session's first inference call and offers four operators. `gt` means strictly after and `gte` means at or after, while `lt` means strictly before and `lte` means at or before. To select July 9, 2026 in UTC, set `gte` to `2026-07-09T00:00:00+00:00` and `lt` to `2026-07-10T00:00:00+00:00`.

**Is a timestamp such as `2026-07-09T00:00:00` acceptable?**
It lacks the UTC offset, which these RFC 3339 filter values require.

**How many sessions come back at once?**
Up to 100 by default. Setting `limit` changes that to any number from 1 to 500.

**Can I step back to the previous page?**
There is no reverse cursor. Paging moves forward by sending the `next_page` value from one response as the `page` parameter of the next request, and a null `next_page` signals the end. The token begins with `page_`, but its format may change without notice, so clients should not interpret its contents.

**Can the list be ordered by latest activity?**
The order is `created_at` descending, with ties settled by a fixed server-side order. `updated_at`, the time of the last retained inference call, is never part of the sort.